`respectGitignore`, the Claude Code setting for whether the `@` file picker omits files matching `.gitignore` patterns, can be stored in two kinds of places. It can go in any settings file, and it appears in `/config` as **Respect .gitignore in file picker**. That toggle writes `respectGitignore` to `~/.claude.json`. Claude Code falls back to the value in `~/.claude.json` when no settings file sets the key.